A DevOps engineer at a fintech startup has his team's Claude Desktop settings saved in a file and wants them loaded into the Enterprise Admin Console without re-entering each one. The console's import does this:

1. Go to **Organization settings > Desktop 3P > Connection** and click **Import configuration…**.
2. Choose the file or paste its text.
3. Review the changes and the list of values that the console can't store, such as API keys and bootstrap keys.
4. Make sure the file's request headers hold no secret, then click **Replace configuration**.

If the file's connection can't be stored, the console keeps his saved connection. A file can also turn automatic import of users' earlier work on or off, so before users sign in he rechecks **Automatically import earlier third-party sessions** on the **Capabilities** page.